Pricing, model IDs and deprecation details for Claude Fable 5 all sit under platform.claude.com, so a developer collecting links might expect the model's safety write-up to be hosted on that domain too. It is on anthropic.com instead, and it treats Claude Fable 5 jointly with Claude Mythos 5. The document in question is the system card for the two models, published at https://www.anthropic.com/claude-fable-5-mythos-5-system-card.